**Q: I saw "dark factory" in a write-up about Datadog's agent work. Did Datadog come up with that term?**

The credit goes elsewhere. Anthropic's July 21, 2026 article on Temper, Datadog's verified runtime for agent-written specifications, says Simon Willison popularized the term. A dark factory is a software process in which agents keep working without humans on the virtual factory floor. Datadog applies the idea to Helix, its Kafka-comparable streaming service. In the Helix dark factory, Temper serves as the agent control plane, the tool-builder layer and the Helix control API.